**Repository boolean values ignored under a Claude Code sandboxing policy**

`enableWeakerNestedSandbox`, `enableWeakerNetworkIsolation`, `allowAllUnixSockets` and `allowLocalBinding` are ignored for sandboxed commands when a repository's `.claude` settings set them to `true` and managed settings restrict repositories. A repository's `false` for `enabled` or `failIfUnavailable` is ignored too, but only when that same key is `true` in user settings. The restriction needs Claude Code v2.1.285 or later and managed settings with `sandbox.enabled` set to `true`, plus `sandbox.network.allowManagedDomainsOnly` set to `true` or `sandbox.allowUnsandboxedCommands` set to `false`.